On a hobby marketplace with no Anthropic credentials configured, a volunteer named Oskar was surprised to see the plugin scan still report on tool servers. He asked whether anything useful runs without a key, and where he could read the rules it applies.

The scan-plugins action in anthropics/claude-plugins-community includes a static pin check alongside its AI review. This check is deterministic and auth-free, independent of the AI review, and it runs even when Anthropic auth is absent. It statically classifies every MCP server declared in each target's `.mcp.json` and in the `mcpServers` of its `plugin.json`, looking for servers whose launched package is not fixed to a version. Oskar can read the classifier logic in `lib/pin-check.sh`, which has a provenance header, and see the golden vectors it is tested against in `test-pin-check.sh`.